To delete messages from a Zoom Contact Center inbox, create or update an inbox, delete inboxes or change an inbox email notification, the classic OAuth scope listed by the Zoom plugin's scopes reference in anthropics/knowledge-work-plugins is `contact_center_inbox:write:admin`. Viewing is assigned elsewhere. Five APIs (List inboxes, Get an inbox, List an inbox's messages, List an account's inbox messages and Get inbox email notification list) sit under `contact_center_inbox:read:admin`.